**`client.beta.memory_stores.memories.create` (Anthropic Python SDK)**

The `client.beta.memory_stores.memories.create` method writes a file into a Claude Managed Agents memory store, the persistent set of files an agent reads and writes across sessions. It takes the store's ID, a `path` and the `content` text, and it returns an object whose `.path` gives the file's location. The store has to exist, so the call must run before the store is deleted. Memory stores are in public beta, and the SDK adds the `anthropic-beta` header automatically for methods under `client.beta`.

```python
seeded = client.beta.memory_stores.memories.create(
    store.id,
    path="/purchase-history.md",
    content="## Recent purchases\n- Canvas tote, olive, $89 (Jan 2026)\n",
)
print(f"Seeded {seeded.path}")
```